**The five-step eval workflow as a foundation**

The five-step prompt evaluation (eval) workflow provides a solid foundation for building one's own evaluation system for Claude prompts. Its steps are drafting a prompt, creating an evaluation dataset, feeding prompts through Claude, feeding the responses through a grader, and changing the prompt and repeating. One caution applies to the grader, the component that scores responses: there is complexity in implementing an effective one.